Season-long crop-planning threads at an agricultural cooperative are approaching 1 GiB of events, and the cooperative's self-hosted Claude Managed Agents servers run on Kubernetes. A turn that reads a thread larger than the server's event read limit ends the session, so the operator wants more headroom.

By default, that limit follows the container's memory limit. The operator raises the server Helm chart's `server.resources.limits.memory` from its default of 6 GiB (10 GiB gives a 2 GiB read limit). If `server.goMemLimit` is set, it must go up too. The change is then applied from the top directory of the installed release's archive, not a newer one, with every values file and `--set` value that the servers use now added to the first command:

```bash
helm upgrade cma-server kubernetes/server/chart --namespace cma-server --wait
kubectl -n cma-server rollout restart deployment -l anthropic.com/role=server
kubectl -n cma-server rollout status deployment -l anthropic.com/role=server --timeout=5m
```